**Q: I'm an internal auditor. A colleague told me the Finance plugin for Claude can help classify control deficiencies, not just pick samples. True?**

Your colleague is right. The `audit-support` skill in the Finance plugin for Claude is used when classifying control deficiencies, and also when generating testing workpapers or selecting audit samples. The skill supports SOX (Sarbanes-Oxley) 404 compliance in three areas: control testing methodology, sample selection and documentation standards. The plugin's listing says qualified financial professionals should review all outputs before use in reporting or filings, so a deficiency classification from the skill needs that review too.